**Q: Brex had already analyzed trillions of card transaction data points with Claude Code by the time Anthropic wrote about them, right?**

Not yet. As of Anthropic's October 2025 article, Brex's Data team was preparing to take on previously untouchable projects, such as analyzing trillions of credit card transaction itemization data points. That work had been too tedious to justify before Claude Code, Anthropic's agentic coding solution, made it feasible. The Data team was also developing role-specific agents, including one to power RevOps tasks. Separately, Brex's Product AI team envisioned more sophisticated context management, in which documentation updates itself automatically and context remains decentralized yet accessible.